Four managed settings keys make up a typical Claude Code plugin policy. `strictKnownMarketplaces` is the allowlist, here permitting the official marketplace, any repository under `your-org`, and skills-directory plugins. `extraKnownMarketplaces` registers both marketplaces. `enabledPlugins` force-enables `code-formatter` and `deploy-helper`. `disableSideloadFlags` rejects `--plugin-dir`.

```json
{
  "strictKnownMarketplaces": [
    { "source": "github", "repo": "anthropics/claude-plugins-official" },
    { "source": "github", "repo": "your-org/*" },
    { "source": "skills-dir" }
  ],
  "extraKnownMarketplaces": {
    "claude-plugins-official": {
      "source": { "source": "github", "repo": "anthropics/claude-plugins-official" }
    },
    "your-marketplace": {
      "source": { "source": "github", "repo": "your-org/your-marketplace" },
      "autoUpdate": true
    }
  },
  "enabledPlugins": {
    "code-formatter@your-marketplace": true,
    "deploy-helper@your-marketplace": true
  },
  "disableSideloadFlags": true
}
```